A video about surfing benefits from excitement and visual appeal, while a video about programming needs definitions and clear explanations. If a social media tool sends both topics to Claude through the Claude API with the same generic script-writing prompt, that prompt cannot serve both effectively. Recognizing the first as entertainment and the second as educational content, and handling each with its own specialized prompt, is the job of a routing workflow.